Hiro handles legal operations at a media agency, where agreements are scattered across Google and Microsoft systems. His routine is to download each NDA, paste its text into a chat window, and later upload the cleared file to the signing tool by hand.

Claude Cowork can work directly with those systems through connectors, which link Claude to a tool. For NDA triage, Hiro adds one connector for each tool he wants Claude to use: Google Drive, Microsoft 365 and, optionally, DocuSign. Each has its own Connect button. DocuSign is the tool that cleared NDAs can be routed to for signature, but triage can be set up without it. Hiro controls the permissions and access, so he decides which tools Claude is connected to.